How quickly does a breached control band turn into a written diagnosis waiting for triage? That interval, from the breach timestamp in the detection script's log to an `intent.md` planning document in the queue, compared with how long an incident used to take to reach post-mortem action, is an early sign of progress. Later signs are the proportion of findings that end as merged fixes, checked against PR history, and a drop in repeat incidents of one class as each fix adds eval cases. Anthropic's AI-native SDLC playbook of August 2026 uses these indicators for its closing-the-loop play.